The Conductor MCP server, a brand analytics plugin in the Claude marketplace, lists 24 tools on its page. Four of the first five have names ending in "insights": `ai_brand_insights`, `ai_citation_insights`, `keyword_insights` and `ai_query_fan_out_insights`. The remaining one of those five is `tracked_configs`. Conductor also has three tools whose names begin with "pages": `pages_discovery`, `pages_detail` and `pages_trends`.